Two principals get access in the sample KMS key policy for customer-managed encryption keys (CMEK) on Claude Platform on AWS. The root of the AWS account hosting your organization, written `arn:aws:iam::<AWS_ACCOUNT_ID>:root` with that account's ID, holds `kms:*` through the `AccountRootAdmin` statement. The service principal `aws-external-anthropic.amazonaws.com` holds four actions split over two statements. `kms:DescribeKey` stands alone in `AllowClaudePlatformOnAWSDescribe`, while these three appear in `AllowClaudePlatformOnAWSCrypto`:

```json
"Action": ["kms:Encrypt", "kms:Decrypt", "kms:GenerateDataKey"]
```